**Migration questions: moving an agent off Claude Sonnet 4.5**

*Why plan a move?* On Anthropic-operated platforms, Claude Sonnet 4.5 is retired. A deployment on a partner-operated platform follows that partner's own retirement schedule.

*Which context feature could be lost?* Claude Sonnet 4.5 has context awareness, the ability to follow its remaining context window through a conversation and pace long-running work by the space left instead of guessing at the token count. Claude Haiku 4.5 is the only other model with it.

*Is there code to remove or port?* Context awareness was never something to enable, and the Claude API added the tags itself. An example is the total placed in the system prompt:

```xml
<budget:token_budget>200000</budget:token_budget>
```

Developers do not send this tag themselves.

*Will a newer model, such as Claude Sonnet 4.6, get those tags?* No. Apart from Claude Sonnet 4.5 and Claude Haiku 4.5, no Claude model receives them. The way to give a model an explicit budget is task budgets, a beta feature limited to models that support it.

*Does thinking use context differently after the move?* It can. Claude Sonnet 4.5 strips previous thinking blocks: after a tool use cycle ends and a new `user` turn is added, the API drops that cycle's thinking when it is passed back. Claude Sonnet 4.6 and later Sonnet models keep previous thinking by default, so the block remains and occupies the window until it is removed with thinking block clearing, a context editing strategy.